**A user mentions forms, and one extra file may load**

When a user brings up PDFs, forms or document extraction, or works with PDF files, an Agent Skill whose `description` names those triggers becomes relevant. In Anthropic's example, that description also lists extracting text and tables, filling forms and merging documents. Claude then finds a short "Quick start" in `SKILL.md` and these links:

```markdown
## Advanced features

**Form filling**: See [FORMS.md](FORMS.md) for complete guide
**API reference**: See [REFERENCE.md](REFERENCE.md) for all methods
**Examples**: See [EXAMPLES.md](EXAMPLES.md) for common patterns
```

The linked files stay unloaded until needed. The Skill is `pdf-processing`, and its pattern is called "high-level guide with references".